`@claude approvals rerun <classifier>` can rerun a single classifier that the Claude Approvals policy uses, either Code Review or a custom classifier. Put it alone on the first line of a new comment. For Code Review:

```
@claude approvals rerun claude/code_review
```

For a custom classifier:

```
@claude approvals rerun repo/change_risk
```

The pull request must be non-draft and outside observe mode, and each run is billed. On a fork's pull request, vouch for the latest commit before using the command.